**Q: Last week I explained my whole garden layout to Claude in another chat. Can it look that up so I don't have to retype it in a new one?**

Yes, if you're on a paid plan. Users on Pro, Max, Ultra, Team and Enterprise can prompt Claude to search through previous conversations and reference relevant information in a new chat. You could ask Claude to search your past chats for the garden layout and use it for today's question. Giving Claude that extra context spares you from supplying the same information again and again. Recall within a single chat is open to all Claude users, while searching earlier conversations is a paid-plan capability.